**Vaults and their compliance activity types**

Vaults on the Claude API platform are workspace-scoped containers that store credentials agents use to access external tools. Archiving a vault archives the credentials stored in it, and permanently deleting a vault deletes them. The feed at `GET /v1/compliance/activities` records vault events as `platform_vault_created`, `platform_vault_updated`, `platform_vault_archived` and `platform_vault_deleted`. Events on individual credentials are `platform_vault_credential_created`, `platform_vault_credential_updated`, `platform_vault_credential_archived` and `platform_vault_credential_deleted`.